**Difficulty-stratified task sampling in the Picking the Right Model workshop**

Sierra's `tau2-bench` includes 50 airline tasks, and the demo in Anthropic's Picking the Right Model workshop runs only 20 of them for the sake of time. Those 20 were not drawn as the first tasks in the file. They form a difficulty-stratified subset: tasks were ranked by how often a Haiku baseline passed them across 3 trials, and the subset draws from different levels of that ranking. (The Haiku model in the workshop's sweep is `claude-haiku-4-5`, and its Opus model is `claude-opus-4-7`.)

The subset has four parts. Five tasks are hard but solvable: Haiku passed none of its three attempts, while Opus at high effort passed two or three. The subset also holds all 5 tasks that Haiku passed once in three tries and all 8 that it passed twice. Two easy tasks serve as anchors. Task 7 was left out because no configuration solved it. The resulting IDs are:

```
0 1 2 6 8 9 10 11 14 15 16 17 18 19 20 22 31 33 41 42
```

A user who wants a fresh list can follow the procedure in the workshop's eval-audit-and-sweep skill: run Haiku with thinking turned off on all 50 tasks a few times, group the tasks into buckets by how many times they passed, and sample across those buckets.

The skill passes the list with `--task-ids` rather than `--num-tasks N`. The second flag takes `tasks[:N]`, whereas naming the IDs makes the set explicit. Repeated runs are handled simply too. tau2 forwards `--seed` to the LLM call, but according to the skill Anthropic ignores it, so the flag is omitted and each trial is an independent rerun.